Where is the remove option? A developer at a plant-delivery shop finds a menu on one entry and only a small icon on another, and isn't sure she is allowed to use either.

On the Security posture page in claude.ai, any member who can attest (save a value on a control) can also clear an attestation. In the control's details, **Clear attestation** sits in the actions menu at the end of the attestation's line. Some attestations have a button with a trash icon in place of that menu; one that has ended on an automatic control or an information-only control is an example. The page then asks her to confirm.

Before confirming, she should know that clearing irreversibly deletes the comment, even one she cannot see, and ends an attestation still in effect. The page does not always let her attest on the control again.